**We skipped a paid speed-up in a Claude API latency search because it costs too much per task. The user never gave us a number, though. What goes in that row?**

Mark it "not tried", with the reason "above your cost limit", and include the price. In the options table of a measured latency search (many changes to a workload compared on an eval), any lever skipped for exceeding the cost limit per task shows its price.

Your case needs one more statement. Because the limit you applied is the default and not one the user named, the entry should say that no extra cost was agreed. Had the user named the limit, the reason and the price would be enough. An approved budget for measuring doesn't count as a named cost limit per task.